**Q: I'm writing up an outage and need to know who was paged and when it was acknowledged. Which PagerDuty endpoint gives me that, and is there an account-wide version?**

For one incident, call `GET /incidents/{id}/log_entries`, which returns that incident's paging, acknowledgement and resolution timeline and accepts `is_overview` and `include[]`.

The account-wide version is `GET /log_entries`. Its parameters are `since`/`until`, `team_ids[]`, `include[]` (`incidents`, `services`, `channels`) and `is_overview`. Setting `is_overview` to true keeps only the high-level entries: trigger, escalate and resolve.

```
GET /incidents/{id}/log_entries
GET /log_entries?is_overview=true
```

These endpoints are documented in the reference of the pagerduty-api skill, in the PagerDuty plugin of Anthropic's claude-tag-plugins repository.